**Background sessions and protected folders on macOS**

Claude Code background sessions on macOS handle protected folders separately from your terminal. When Claude needs to read or write files in places such as `~/Desktop`, `~/Documents`, or `~/Downloads`, the session host makes its own request for access. Should reads in those folders fail with `Operation not permitted`, the remedy is to grant folder access to background sessions.